Suppose Claude has made a deck and the user wants it in their cloud storage. The user can ask Claude to put it there, provided the storage app is a connected app that supports files. Requests also work the other way, with Claude saving a file that the app offers when asked. Both actions belong to the Claude feature called file transfers with connectors.